On List chats and Get chat messages, the Claude Compliance API returns a 503 error if it can't read a chat's tags (user-set labels such as a cost code). Retry the request with backoff. The impact is wider on List chats, where a single Claude Enterprise chat with unreadable tags causes the whole page of results to fail rather than just that chat's entry.